About 2 hours of total human time is the figure Anthropic's On-Call Kit README gives for its complete non-CI example run. The run is fictional, and it shows the kit applied to an on-call other than CI and build infrastructure, with the policy file already filled in. Readers who want to see the kit adapted from start to finish can find this run in the repository under `examples/run1-webshop/`.